A harness bug that confounds a model comparison is a failure mode in an eval that only one of the compared models triggers, for instance a tool-calling convention that the harness (the code running the eval) rejects from that model. It is not a capability difference. When a `/claude-api hillclimb` loop on a Claude-powered app has compared models, failures are classified per model first, and only then is a gap quoted. The gap is given twice: with those attempts and without them.